"0 of 300 succeeded," says the summary email at a beekeeping-supplies shop, yet the FAQ answers that Claude wrote in the bulk run are clearly there when printed. The Ruby code counts entries where `entry.result.type == "succeeded"`.

The quotation marks are the bug. With Message Batches, the Claude Ruby SDK returns each result's `type` as a Symbol, such as `:succeeded` or `:errored`. The batch's `processing_status` is also a Symbol, such as `:ended`. A String never matches either one.

```ruby
done = client.messages.batches.retrieve(batch.id).processing_status == :ended

count = 0
client.messages.batches.results_streaming(batch.id).each do |entry|
  count += 1 if entry.result.type == :succeeded
end
```

Any check against `"ended"` elsewhere in the script needs the same fix. The corrected count deserves one caution: `:succeeded` includes refused and cut-off replies, so `result.message.stop_reason` needs a look too.